A designer on a reading app worries about a plan to use two different models. She fears readers will feel bounced between separate assistants, one for quick summaries and another for harder questions.

Anthropic's description of pairing Apple's on-device models with Claude through the Foundation Models framework speaks to that concern. In its June 8, 2026 announcement, Anthropic wrote: "It's one experience for the user, backed by the right model for each step." The framework gives Swift apps native access to models. Apple's on-device models handle fast, local tasks like summarization or extraction, and the app hands off to Claude, through Anthropic's Swift package, when a request calls for multi-step reasoning, code generation and more. Claude's response can be streamed back into the same view, so a reader's quick summary and harder question can be answered in one place.